**Reach of the first credential added from Claude's connectors**

In Claude Tag, the first credential added for a service such as Vercel from the **Claude's connectors** tab is on in every workspace and channel as soon as it is saved. An admin who wants the connector to reach fewer places should review where a new connector applies before clicking **Connect**, since that click is what saves the connector.